**Q: I'm building a chat history sidebar on the Claude Agent SDK for Python. It should list old sessions, open one, rename or label it, and show when it was created. What's built in?**

The Claude Agent SDK for Python gained these pieces over three releases. Version 0.1.46 added the top-level functions `list_sessions()` and `get_session_messages()` for retrieving past session data, which covers listing sessions and loading their messages.

Version 0.1.49 added `rename_session()` and `tag_session()`, the latter with Unicode sanitization. Version 0.1.50 then added `get_session_info()` for retrieving session metadata, and put `tag` and `created_at` fields on `SDKSessionInfo`, the type that holds session information. Your whole list is covered from version 0.1.50 onward.